**`effort` for `computer_20251124` on Claude Opus 4.7**

`computer_20251124` is the computer use tool version that Claude Opus 4.7 supports, and it requires a beta header. For this pairing, internal benchmarking suggests two `effort` values. `high` is the one to start from as the default. `low` is suggested when the workload is high-throughput or cost-sensitive. These are suggestions for Claude Opus 4.7 specifically; Claude Sonnet 4.6 and Claude Opus 4.6 have a different suggested default.